A type checker run on a pharmacy-supply distributor's code, just after installing version 1.x of the `anthropic` Python SDK, flags a dozen calls that extract typed orders. Each call spells out, for clarity, that it doesn't want streaming.

The flagged keyword is `stream`, which 1.x removed from both `messages.parse()` and `beta.messages.parse()`. Where the value is `False`, the repair is to delete it:

```python
# 0.x
result = client.messages.parse(..., output_format=Order, stream=False)

# 1.x
result = client.messages.parse(..., output_format=Order)
```

`Order` here is the distributor's Pydantic model for the structured output. A call that passed `stream=True` loses no streaming either, because that argument never made `parse()` stream on 0.x. Code that actually wants streaming with a typed result switches to the `client.messages.stream()` helper, which supports the same structured-output types.